`uncached_input_tokens`, `cache_read_input_tokens`, `cache_creation`, `output_tokens` and `server_tool_use.web_search_requests` are the metrics on each usage item in the Claude API's legacy Messages usage report, `GET /v1/organizations/usage_report/messages`. In order, they give the uncached input tokens processed, the input tokens read from the cache, the input tokens for cache creation, the output tokens generated and the number of web search requests made. An excerpt of one item follows.

```json
{
  "cache_creation": {
    "ephemeral_1h_input_tokens": 0,
    "ephemeral_5m_input_tokens": 0
  },
  "cache_read_input_tokens": 200,
  "output_tokens": 500,
  "server_tool_use": {
    "web_search_requests": 10
  },
  "uncached_input_tokens": 1500
}
```